`headers_wo_version` goes together with `headers_wo` when you put the request headers of an imported `anthropic_beta_telemetry_destination` under the Anthropic Terraform provider. Set `headers_wo` and a new `headers_wo_version` in the same apply. The step is needed because the API never returns header values, so configuration generated on import has no `headers_wo`. The imported destination still keeps the headers it sends to your observability platform, for example that platform's API key.